Operational judgment that once lived only in people's heads can build up inside an agent system if human decisions are saved. That is the mechanism Anthropic's case study describes for Duvo, the startup running operations agents for large retail and CPG companies. A person must approve any high-risk action, and the Duvo agent keeps that person's response so that it carries over to later runs.